**Why parsed-and-rebuilt JSON breaks Zoom webhook signatures**

Turning a parsed JSON payload back into text can change its spacing or reorder its keys. For a Zoom webhook, that is a common route to a 401 or "Invalid signature", since the HMAC, a keyed hash, ends up computed over different bytes than were received. The remedy in the Common Issues guide of the Zoom plugin, a Claude plugin in Anthropic's knowledge-work-plugins repository, reads "capture raw body before JSON parsing" and verify using the exact raw request body bytes.